**What routes would you give a proxy that manages Zoom Scribe batch jobs?**

Five routes cover it, going by the Samples Validation reference in the Scribe skill of the Zoom plugin for Claude. Drawing on Zoom's official `scribe-quickstart` sample, it says batch helper routes are naturally expressed as:

```
POST /batch/jobs
GET /batch/jobs
GET /batch/jobs/:jobId
GET /batch/jobs/:jobId/files
DELETE /batch/jobs/:jobId
```

Two of them address the collection at `/batch/jobs`, and three address a single job through `:jobId`. These are helper routes taken from the sample app. For decisions about endpoints and request shapes, the reference says to stay anchored to the AI Services docs and the API Hub inventory.